The `--check-integrations` flag of the ai-governance-legal plugin's cold-start-interview skill is what a user runs after setting up a connector later than onboarding:

```
/ai-governance-legal:cold-start-interview --check-integrations
```

During the interview itself, once the connector check is done, the skill directs Claude to write two sections into the plugin config, `## Who's using this` and `## Available integrations`. It also has Claude merge the logic for the work-product header, the label placed on each output, into the config's existing `## Outputs` section.